**`oidc.form_action_origins` (Claude apps gateway)**

`form_action_origins` adds origins to the `Content-Security-Policy: form-action` directive of the Claude apps gateway's `/device` page. The gateway already allows `'self'` and the origin of the discovered `authorization_endpoint`, but Chrome enforces `form-action` against the entire redirect chain. If the identity provider redirects through a second host, such as Azure AD federated to ADFS, hub-spoke Okta or a corporate SSO interceptor, list every origin that the authorization request may redirect through.

```yaml
oidc:
  form_action_origins: [https://adfs.example.com]
```